`resource_arn` is a field on each agent returned by the beta List Agents endpoint for Claude Managed Agents on Amazon Bedrock. It holds the ARN (Amazon Resource Name) of the agent itself and is not the ARN of an IAM role. The value never changes and has a maximum length of 512 characters. For an agent that was created without one, the field is null.

```json
"resource_arn": null
```